**Q: I'm sorting the memory tools in Claude Managed Agents on Amazon Bedrock into readers and writers. I put `memory_delete` with the writers even though it removes things. Is that right?**

Yes, `memory_delete` counts as a write tool. The seven memory tools in Claude Managed Agents on Amazon Bedrock split into a group of three and a group of four. The ones that read are `memory_list`, `memory_read` and `memory_search`. The ones that write are `memory_write`, `memory_str_replace`, `memory_append` and `memory_delete`. So listing and searching sit with reading, while replacing a string, appending and deleting all sit with writing. All seven names are values of the identifier type `BetaManagedAgentsMemoryToolName`.